# Decision guide: keeping or changing the 0.8 / 0.2 hybrid weights

The hybrid retriever in the Claude Cookbook guide "Enhancing RAG with contextual retrieval" (September 13, 2024) is a Python function with two adjustable weights:

```python
def retrieve_advanced(
    query: str,
    db: ContextualVectorDB,
    es_bm25: ElasticsearchBM25,
    k: int,
    semantic_weight: float = 0.8,
    bm25_weight: float = 0.2,
):
```

`ContextualVectorDB` supplies semantic search over contextual embeddings, and `ElasticsearchBM25` supplies BM25 keyword search. The defaults favor the semantic side, 0.8 to 0.2, and are open to experiment.

**Which strength does your data call for?** Semantic search captures conceptual similarity and paraphrases but can miss exact keyword matches. BM25 catches exact terminology, function names and specific phrases but lacks semantic understanding. The weights set the balance between the two.

**Do you need a view of one query?** Call `retrieve_advanced`, which returns `final_results, semantic_count, bm25_count`. Every result carries `chunk` and `score`, plus the flags `from_semantic` and `from_bm25`. The counts credit 1 to a method for a result only it retrieved, and 0.5 to each method for a shared result.

**Do you need a view of the whole evaluation set?** Use `evaluate_db_advanced(db, original_jsonl_path, k_values=None, db_name="Hybrid Search")`. It reads the JSONL file, builds the BM25 index from the vector database, and measures Pass@k, a check of whether the correct ("golden") chunk appears among the first k retrieved.

```python
results = evaluate_db_advanced(contextual_db, "data/evaluation_set.jsonl")
```

Omitting `k_values` gives `[5, 10, 20]`. The returned dict maps each k to its results and to the semantic versus BM25 breakdown.

**Are you comparing weights?** The evaluator has no weight parameters and calls `retrieve_advanced(query, db, es_bm25, k)`, so it measures the defaults. To test another pair, edit that call to pass `semantic_weight` and `bm25_weight`.